**Q: Claude Code was already a finished, fully released product when it was demoed in the Box webinar, right?**

No. At the time of the Anthropic and Box webinar "AI agents in the Enterprise," Claude Code was in research preview. Anthropic described it as the company's first agent product and billed the live demonstration as an "exclusive first look." That demo of Claude Code and agent capabilities was one of the session's listed topics, alongside leadership lessons from speakers at both companies. The research preview label describes Claude Code's status when the webinar was presented.